Ahead of applying for a car loan, a landscaper has three questions about her credit: what the number is now, what affects it, and how it has moved over time. She keeps her accounts with OnePay and would like to ask Claude.

The OnePay integration in the Claude marketplace includes three credit score tools among the 20 tools, or named functions, that it lists:

```
get_credit_score
get_credit_score_factors
get_credit_score_history
```

Going by their names, one concerns the score, one its factors, and one its history, which lines up with her three questions. The listing gives these names without further description. They are separate entries from the two credit card tools, `get_credit_card_summary` and `get_credit_card_transactions`. She connects Claude to OnePay through the "Add to Claude" link at claude.com/marketplace/plugins/onepay.